A saved list of attributed accounts carries its origin in its name: the agreed definition of outcomes, the slice of rep actions that was analyzed, and the time window. The segment holds organizations and is set up without a filter, with the organizations added afterwards in a separate call. In Common Room's roi-attribution skill, found in the partner-built Common Room plugin of Anthropic's knowledge-work-plugins repository, Claude creates it through `commonroom_create_segment`, passing `entityType` as `organization`.